**Default JSON validation of streamed tool arguments**

JSON validation is the Anthropic API's default treatment of tool arguments during streaming. The API does not pass along each chunk the moment Claude generates it. It buffers chunks until a top-level key-value pair is complete, validates that pair against the tool's schema, sends all buffered chunks for the pair at once, and then repeats for the next top-level key.

```json
{
  "abstract": "This paper presents a novel...",
  "meta": {
    "word_count": 847,
    "review": "This paper introduces QuanNet..."
  }
}
```

For these arguments, the cycle runs first for `abstract` and then for `meta`.